# Briefing for maintainers: files and boundaries around gap-surfacer

**Subject.** The gap-surfacer skill in the regulatory-legal plugin of Anthropic's claude-for-legal repository.

**How it is reached.** It is a reference framework marked `user-invocable: false`. The gaps and comments skills load it ahead of substantive work, so it sits behind both `/regulatory-legal:gaps` and `/regulatory-legal:comments`.

**Its own file.** Gaps live in `gap-tracker.yaml` under `~/.claude/plugins/config/claude-for-legal/regulatory-legal/`. Two fields have fixed sets of values:

```yaml
gap_type: "partial"  # none | partial | full | new-policy | watch | comment-decision
status: "open"  # open | in-progress | closed | risk-accepted
```

The `due` field may be a regulation's effective date, an internal deadline or a comment deadline.

**The file it leaves alone.** `comment-tracker.yaml`, in the same directory, belongs to the comments skill. Two skills write to it: reg-feed-watcher, which logs notices of proposed rulemaking (NPRMs) automatically, and the comments skill, which tracks comment decisions that users initiate. Gap-surfacer neither reads nor cross-references it. Anyone changing the comment-tracker schema must update both actual consumers.

**Matter workspaces.** The skill checks `## Matter workspaces` in the practice-level CLAUDE.md. When `Enabled` is `✗`, the default for in-house users, practice-level context is used and the matter machinery stays invisible. When workspaces are enabled but no matter is active, Claude is told to ask the user to run `/regulatory-legal:matter-workspace switch <slug>` or say `practice-level`. The active matter's `matter.md` supplies context and overrides, and outputs go to `~/.claude/plugins/config/claude-for-legal/regulatory-legal/matters/<matter-slug>/`. Another matter's files are never read unless `Cross-matter context` is `on`.